`runFixture()` is the single code path behind all verification in Verifiable React, the todo sample in anthropics/cwc-workshops. The runner's sequence is mount → act → verify → verdict. Three consumers call this path: the dashboard through its "Run all" button, the agent through `window.__verify.runAll()`, and CI through `bun run verify` and its vitest matrix. They share one verdict taxonomy, `PASS | FAIL | BLOCKED | SKIP`, and individual checks are marked `ok`, `fail`, `warn` or `probe`.